# Post-incident review: an agent update reached every new session

**System.** A team runs a report-building service on Claude Managed Agents (beta, header `managed-agents-2026-04-01`) through the Claude API with the Python SDK. Each job gets its own session, which is an agent instance running in an environment and holding the job's conversation history. The agent and the environment are separate resources that the team created beforehand.

**What happened.** An engineer produced a new version of the agent, planning to try it on a few jobs. Every session created afterwards ran the new version. The launcher contained this call:

```python
session = client.beta.sessions.create(
    agent=agent.id,
    environment_id=environment.id,
)
```

**Cause.** The call supplies both required IDs and is valid. Agents, however, are versioned resources, and an ID given as a bare string means that the session is created with the latest version.

**Fix.** Production jobs now pass `agent` as an object that names a version:

```python
pinned_session = client.beta.sessions.create(
    agent={"type": "agent", "id": agent.id, "version": 1},
    environment_id=environment.id,
)
```

With the object form, the team decides exactly which version a session runs, and it can stage the rollout of a new version independently.

**A second finding.** While testing the fix, the engineer created a pinned session by hand and saw no activity. That was expected. The session lifecycle has two steps: creation comes first, and work begins when a user event is sent. The service normally sends that event in a later request, which the manual test skipped. Passing `initial_events` on the create call would have merged the two steps into one.